**Q: A client project ended and I'm retiring its memory store. What do I give up by archiving it, and what can I still do afterwards?**

Archiving a Claude Managed Agents memory store (public beta) is permanent, since no unarchive exists. From then on the store can't be updated or attached to new sessions, and its memories can't be created or updated. Finish any renaming or last edits beforehand. The API still allows four things on an archived store: reading its memories, deleting them, redacting past memory versions (the immutable snapshots of each change), and deleting the store itself. Sessions that already had it attached stay attached, though the store turns down new memory writes.